**`sdk_mcp_manifests`**

`sdk_mcp_manifests` is a capability value reported in `SDKSystemMessage.capabilities`, the list of protocol behaviors on the TypeScript Agent SDK's init message. It means the `initialize` control request accepts `sdkMcpServerManifests`. Those manifests are MCP handshake results captured from your application's in-process SDK MCP servers. Claude Code advertises the capability in v2.1.286 or later.